**Disable** and **Delete** are the two controls for stopping a key on the API keys page of the Claude Console (`platform.claude.com/keys/api-keys`). **Disable** is reversible, because **Re-enable** turns the key back on. **Delete** is permanent. One condition blocks the reversal: while the setting **Allow creating new API keys** is turned off, a disabled key can't be re-enabled.